`type`, `url` and `name` are the required string fields of each `mcp_servers` entry in the beta MCP connector for Claude's Messages API. The only `type` currently supported is `url`. The `url` gives the Model Context Protocol server's address and has to start with `https://`. The `name` uniquely identifies the server, and exactly one MCP toolset in `tools` must reference it.

```json
{
  "type": "url",
  "url": "https://example-server.modelcontextprotocol.io/sse",
  "name": "example-mcp"
}
```